A TRES Finance export with a Chart of Accounts Summary tab and a 58-column raw_data tab is the ERP Pre-Sync report, API type `PRE_SYNC_JOURNAL`. Its key columns include the debit side (Debit Account, Debit Amount) and the credit side (Credit Account, Credit Amount), along with Configuration Status, Missing Account Flag, TX Hash, Date, Classification, Fiat Value and ERP Document Type. The tres-report-advisor skill, part of the TRES Finance plugin for Claude Code, files this two-tab report under ERP Reports, the category for enterprise resource planning (ERP) sync.